Generative art that relies on randomness can be asked to show deliberate intent, and one Claude skill makes that an explicit instruction. Its stated target is controlled chaos refined through deep expertise, with random noise named as the thing to avoid. Reaching that target means careful tuning of each parameter, a purpose behind each pattern, and code that seems to have passed through countless iterations in the hands of a master generative artist. These directions are the craftsmanship requirements of algorithmic-art, a skill (a folder of instructions Claude loads for specialized tasks) in the anthropics/skills repository on GitHub.